`intercom-device-id-#######`, `intercom-id-#######` and `intercom-session-#######` are the three Intercom cookies used on anthropic.com and claude.ai. The first serves functionality and security and has a lifespan of 9 months. The other two serve support preferences and last 1 week each. Although Intercom is a third party, Anthropic classes all three as necessary cookies, which cannot be refused.